**Rotating the key didn't fix the web app's 401**

A single-page app calls the Claude API straight from the user's browser and receives a 401. The developer swaps in a new API key and adjusts the request, with no effect. An organization or workspace setting is blocking browser-sent calls, which carry the browser-added `Origin` header. The working fix is to move the call to the app's own back end. This failure is recognizable by the start of its message: `CORS requests are not allowed for this Organization`.